The Zite plugin for Claude lists four table tools and three field tools among its 19 tools. For tables there are `get_table_schema`, `create_table`, `update_table` and `delete_table`. For fields there are `create_field`, `update_field` and `delete_field`. Both groups have a create, an update and a delete tool, and the table group adds one for getting a table's schema.